`page` is the optional pagination parameter of the Claude API's beta Get Artifact Activity endpoint (`GET /v1/organizations/analytics/artifacts`). It takes the opaque cursor from a previous response's `next_page` field and is valid only together with `group_by[]`. Without grouping, the artifact-type cube (rows by `artifact_type` and `is_shared`) is finite and returned in full, so `next_page` is always null.

```bash
curl -G https://api.anthropic.com/v1/organizations/analytics/artifacts \
    -H "Authorization: Bearer $ANTHROPIC_API_KEY" \
    -d 'date=2026-09-01' \
    -d 'group_by[]=user_id' \
    -d "page=$NEXT_PAGE"
```

Here `$NEXT_PAGE` holds the earlier `next_page` value.